**I think Crustdata's Claude plugin has separate tools for jobs and for social posts, including one for Twitter. Correct?**

Correct. The Crustdata plugin for Claude has two job tools and four social post tools. The job tools are:

```
crustdata_job_search
crustdata_job_search_live
```

For social posts, the tools are:

```
crustdata_social_post_search
crustdata_social_posts_by_keyword_v2
crustdata_social_posts_v2
crustdata_get_twitter_posts
```

The one with Twitter in its name is `crustdata_get_twitter_posts`. Spelling differs slightly within the social group: `crustdata_social_post_search` uses the singular `post`, whereas `crustdata_social_posts_by_keyword_v2` and `crustdata_social_posts_v2` use the plural `posts` and end in `_v2`.